**Adapters for the full hill-climbing report viewer**

An adapter lets the full report viewer in the claude-api skill (`build-report.mjs`) render a run directory whose shape differs from the standard `/claude-api hillclimb` layout. It is small, typically a few dozen lines, and follows the skill's report schema. The adapter assembles `Turn[]`, the conversation turns, from raw content blocks, computes `RepResult.perf` from `usage`, and declares the metrics. It is handed directly to `render()`.